An analytics manager notices that some requests from her team are hard reasoning problems over messy data, while others are long jobs with many steps. She asks whether one model should handle both. Block split them, according to Anthropic's case study on its codename goose agent running Claude in Databricks. At the time of that case study, Block chose Claude 3.5 Sonnet for complex data analysis requiring sophisticated reasoning. It chose Claude 3.7 Sonnet for requests that required more steps and planning. Block picked between the two based on the specific task at hand. Across its use of Claude, Block particularly valued tool use and code generation capabilities. The pairing reflects Block's choices when the case study was written, with those two model versions.